`multiagent_20261001` is the dated type name that serves as the single key of an agent's `multiagent` argument in the Anthropic Terraform provider. It lets a Claude Managed Agents agent (the beta resource `anthropic_beta_agent`) hand work to subagents, start workflow runs, and consult an advisor model. Its settings, `subagents`, `workflows`, and `advisor`, are nested inside it. This example enables only subagents:

```hcl
multiagent = {
  multiagent_20261001 = {
    subagents = { enabled = { predefined_agents = [{ self = {} }] } }
    workflows = { disabled = {} }
    advisor   = { disabled = {} }
  }
}
```